A brewery group's systems engineer sends a weekly digest to a team chat channel, and one line of it is copied by hand from a settings screen in claude.ai. He would like a scheduled script to fetch those results instead.

The Compliance API supplies them. On November 5, 2026, it added Security posture data, in beta for Claude Enterprise organizations, including this endpoint:

```
GET /v1/compliance/organizations/{organization_id}/security_posture
```

A call returned the organization's current Security posture results, so his script fills in `organization_id` and posts what comes back. For a record of changes rather than the present state, the same release had the Compliance API Activity Feed record changes to attestations on the **Security posture** page in claude.ai **Organization settings**.